**Which organization compliance settings restrict MCP skills in Claude Code, and how far does each one go?**

The scope differs by setting. In organizations with HIPAA enabled, MCP skills (skills supplied by MCP servers) aren't supported. In organizations with zero data retention, they aren't supported in cloud sessions. In some other organizations, including those with customer-managed encryption keys, skills from connectors aren't supported in Desktop app or cloud sessions.

The sign-in type adds a further limit: with an API key, a Console login, or a long-lived token, zero data retention or customer-managed encryption keys turn MCP skills off. On a cloud provider such as Amazon Bedrock, your administrator decides instead.